A 10:05 run saves its position in the Compliance API Activity Feed and later runs read only beyond it. At 10:20, a Security posture activity with a `created_at` of 10:00 becomes queryable, well past the feed's usual 1-minute indexing lag. Any Security posture activity can be late like this, and a reader that moves only forward by cursor or by `created_at.gte` never sees it. The remedy is a fixed 4-hour look-back window, read again on every run, with already stored activities discarded.